Bids in Adaeze's online charity auction travel between attendees' browsers during a video call, and she needs each incoming bid to show who sent it, what it says and its timestamp. With the Zoom Video SDK for Web, she listens for `command-channel-message`, which fires when a message is received on the command channel. According to the events reference in the Zoom plugin for Claude, its payload has five fields:

```typescript
client.on('command-channel-message', (payload: {
  msgid: string;
  senderId: string;
  senderName: string;
  text: string;
  timestamp: number;
}) => {});
```

`text` holds the message, `senderId` and `senderName` identify the sender, and `timestamp` is the only number. Two details are easy to get wrong. The identifier is spelled `msgid` in lowercase, unlike `msgId` in the `caption-message` event, and `senderId` is a string.